**Taking a break from what Claude has learned**

A translator is covering a colleague's clients for three weeks. Their style rules clash with his, and he has been starting every message with "ignore my usual preferences." He wants those preferences back afterward.

Pausing memory fits. In Claude Desktop on third-party (3P), memory is the set of Markdown notes in which Claude records working preferences, project context, and corrections. Where sessions run on the device, he goes to **Settings > Your Claude** and turns off the **Use memory in sessions** toggle. In Claude Desktop 7.37095.0 or later, the app then asks how to turn off memory, and he selects **Pause memory**.

During the pause, the existing files are kept but neither read nor updated. The other choice in that prompt, **Reset memory**, would delete the notes.